**Q: I spotted "Supermetrics Ads & Marketing Analytics" while browsing Claude plugins. What is it, and which platforms does it work with?**

It is a plugin listed in the Claude marketplace for marketing data. Its listing says it covers advertising analytics, marketing reporting, PPC (pay-per-click advertising), paid social, SEO (search engine optimization) and organic social. The platforms it names are Google Ads, Meta Ads (Facebook, Instagram), GA4 (Google Analytics 4), TikTok Ads, LinkedIn Ads, Search Console, Shopify and HubSpot, followed by "150+ more". The named set therefore mixes ad networks with web analytics, search, store and CRM tools.